A developer at a logistics company runs a freight-quoting assistant on the Claude API. Her security lead logs every time an internal engineer opens customer records, and he asks a fair question: when someone at Anthropic looks at the prompts and responses the assistant sends, where does that show up?

Access Transparency is the Claude Platform capability that answers him. It gives an organization an audit record of human access to its data by Anthropic personnel. The record is delivered through the Compliance API: each human view of retained, covered content by an Anthropic employee appears as an `anthropic_access` activity in the organization's Activity Feed. Covered content means prompts and responses sent through the Claude Messages API or Claude Code sessions, within certain limits. The capability is offered to eligible customers, so her next step is to check the contract terms or ask the Anthropic account representative.